**Deciding what to advertise when an MCP server has several permissions**

An operator who defines several permissions for a Model Context Protocol (MCP) server shouldn't advertise all of them. Only the ones required for basic use belong in `scopes_supported`:

```json
"scopes_supported": ["mcp:tools"]
```

Each permission is created on the authorization server and has to be made available to the clients that will connect. Where the product prepends a prefix to the name, the full prefixed name is the one to use throughout. These permissions are OAuth scopes, and `mcp:tools` is a typical one.